**Q: I kicked off a workflow in Claude Code and it disappeared into the background. How can I see what the agents are doing?**

Run this command to open the run's progress view:

```text
/workflows
```

If you get a list of runs instead, select the one you want and press Enter.

The progress view shows each phase of the workflow along with its agent count. Drill into any phase to see its agents and what each one found.

The background behavior is by design. A dynamic workflow, such as the bundled `/deep-research`, is a script that orchestrates many subagents, and a runtime executes it while your session stays responsive.